**Python example for limiting how much old reasoning gets carried forward, please.**

Use thinking block clearing, part of Claude API context editing, which is in beta. It is meant for conversations that carry `thinking` blocks from earlier turns. Call the beta Messages method, list `context-management-2025-06-27` in `betas`, and put a `clear_thinking_20251015` edit in `context_management`:

```python
response = client.beta.messages.create(
    model="claude-opus-5-6",
    max_tokens=16000,
    messages=[{"role": "user", "content": "Review my plan"}],
    betas=["context-management-2025-06-27"],
    context_management={
        "edits": [
            {
                "type": "clear_thinking_20251015",
                "keep": {"type": "thinking_turns", "value": 2},
            }
        ]
    },
)
```

Here `keep` preserves thinking for the last 2 assistant turns, one of which is the turn in progress. If you later add tool result clearing (`clear_tool_uses_20250919`) to the same request, the thinking edit must come first in the `edits` array.